**How do I get a full legal review of a launch out of the Product Legal plugin?**

Ask for it in plain words, and the launch-review skill handles the request. In the Product Legal plugin from the Claude marketplace, launch-review is triggered by phrases such as "review this launch", "legal review for [feature]" or "can we ship this". It runs a full launch review against two things that belong to you: your framework and your risk calibration. If the review finds something that needs more than a line item, the plugin's feature-risk-assessment skill offers a deeper look at that single feature or product area.